A data analyst named Hana knows some Python but worries about breaking a project she does not understand. She wants to try Anthropic's Agent SDK workshop (the `anthropics/agent-sdk-workshop` repository) and has been making backup copies of every file in case she needs to change them all.

The backups are unnecessary for the guided demo in `01-guided-demo`, because `config.py` is the only file a learner edits. It contains three boolean switches, meaning settings that are either on or off: `ENABLE_TOOLS`, `ENABLE_SUBAGENTS` and `ENABLE_MEMORY`. The file also holds stretch goals. Hana should flip the switches one at a time, in that order, and run `./workshop demo` from the repository root between changes so that she can read how the agent's company briefing differs.